**Version and SDK check before mounting memory in a self-hosted sandbox**

Not every worker can mount memory stores for a self-hosted Claude Managed Agents session, so check yours before attaching a store in this beta feature. Also check how the worker gets started: code of your own that launches it has to pass along the secret of the work item. Two options qualify. One is the `ant` CLI from 1.33.0 onward, and the other, for Go, TypeScript, and Python developers, is the SDK's `EnvironmentWorker`.